Once an edit from Claude has been written to a file, the next question is whether the code still behaves as expected. Running tests answers it, and so does another check that the code works, such as a syntax check on a `.py` file. This follow-up step, verifying changes, is recommended after edits made through `str_replace_based_edit_tool`, the client-side text editor tool available in the Claude API.